**My research agent keeps piling up search results. What does server-side compaction in the Claude Messages API actually do once the conversation gets huge?**

Server-side compaction waits until the conversation reaches a threshold that you configure, measured in input tokens. At that point the API makes a separate model call that summarizes the history, and your agent carries on from that summary instead of from the full transcript. You don't write the summarization step on the client.

Compaction is a beta feature, requested with the `compact-2026-01-12` beta flag and a `compact_20260112` edit inside `context_management`. The Claude Cookbook's agentic search harness, written with the Python SDK and running `claude-sonnet-5-5`, sets the threshold at 200,000 input tokens. Because the agent continues from the summary, it is worth supplying custom `instructions` that say what has to be kept.